A botanical garden's events channel in Slack once told Claude to mention the orchid show. The show has closed, and the developer wants Claude in that channel to go back to whatever the wider workspace says.

With the Claude Tag API, a beta for Claude Enterprise organizations that edits Claude's Slack settings, this is done by clearing the channel's instructions. Clearing means sending `null`, which is `None` in Python. Leaving the key out would keep the old text.

```python
import anthropic

client = anthropic.Anthropic()

channel = client.beta.organization.claude_tag.slack_channels.update(
    "slch_011CZkZmRt4vNq8sHbYw2KdX",
    settings={"instructions": None},
)

print(channel.settings.instructions)
```

The first argument is the channel's `slch_` ID. The returned channel has no instructions. From then on only inherited instructions apply in the channel, such as those set on the workspace, and the channel's other settings keep their values.